On Monday, the finance team at a furniture maker notices that its weekly cloud task in Cowork did not run. Claude Tag's scheduled reminder ran as usual. The only recent change was an admin switching off automated coding jobs.

One setting connects these events. In the Compliance API's effective organization settings (`GET /v1/compliance/organizations/{organization_id}/settings`), the boolean `claude_code_routines_enabled` maps to the admin setting "Scheduled tasks". It reports whether members can create scheduled and webhook-triggered tasks that run Claude Code in the cloud. Turning it off also turns off Cowork's scheduled tasks in the cloud, while Claude Tag's scheduled tasks can still run. A false value matches all three observations. The administrator has to weigh that side effect, since "Scheduled tasks" reaches Cowork users as well as Claude Code developers.